The documentation editor at a hardware firm keeps reminding @Claude, the agent that responds when tagged in a connected chat surface, to follow the house style. She would like to write the guidance down once, in her own words, and have it travel with the rest of her team's settings.

An @Claude identity profile, a named and reusable bundle of policy, has a part for this called the instructions addendum. The `config-guide` skill of the claude-tag-troubleshoot plugin describes it as "optional free text appended to the system prompt". Because it is free text, she can write the style guidance as ordinary sentences. The text is appended, so it is added to the system prompt. The addendum is also optional, which means a profile can carry network rules, credentials, repository permissions or plugins without one.